To find out whether a new Claude for Government tenant is ready for the rest of the agency, a tenant administrator can go to the end of the tenant setup wizard. A live readiness checklist is shown there, in the final step, called Finish. Because the wizard reads the tenant's live state, the checklist changes when settings change, and the **Resume setup** banner comes back on tenant admin pages whenever the checklist stops being satisfied.